`UpdateComplianceSettings` is the IAM action that, together with the Admin role, lets someone turn on the Compliance API in the Claude Console for Claude Platform on AWS. Both are needed. After the Compliance API is on, AWS credentials can be used to read its Activity Feed and to call the Safety Cases API, which is in beta.